**Claude Opus models: permitted fallbacks**

Claude Opus 5.6, Claude Opus 5.5 and Claude Opus 5 have three, two and one permitted fallback models respectively. A permitted fallback model is one that a `fallbacks` list may name, or on which a retry may redeem fallback credit, once the requested model refuses.

| Requested model | Permitted fallback models |
| --- | --- |
| Claude Opus 5.6 | `claude-opus-5-5`, `claude-opus-5`, `claude-opus-4-8` |
| Claude Opus 5.5 | `claude-opus-5`, `claude-opus-4-8` |
| Claude Opus 5 | `claude-opus-4-8` |